A sales engineer asks Claude for a presentation and gets something he can download and open in PowerPoint. His colleague wants to edit it with him inside Claude, and he wonders why he has a file and no shared page.

Claude can make two different things beside the chat. One is a file to download, or to export to places like PowerPoint or Google Docs. The other is an artifact, which has a page that can be shared and edited with teammates right in Claude. That page is what sets an artifact apart.

Since the engineer wants to work with his colleague inside Claude, he needs the artifact, and he can say "make this a Claude Slides deck." Someone who only needs to open the work in PowerPoint can say "give me this as a file for PowerPoint."